A developer joins a company and is asked to work on its self-hosted agent sandboxes. If the developer is a member of a Claude Console organization that has been given access, the steps are signing in at https://platform.claude.com and switching to that organization. Otherwise, the place to turn is the Anthropic account team, which takes the request. These are the two ways in to self-hosted Claude Managed Agents, a product that is available by request.